An IT support technician gets a ticket from the clinical review team: their case was decided, but the results would not save. He needs to know what to look at first.

The team was using the Prior Authorization Review skill, a Claude Code skill in Anthropic's anthropics/healthcare GitHub repository. Its decision stage, Subskill 2 (Decision & Notification), writes a decision record and a provider letter. If a file write fails, the subskill tells Claude to display this error, with the underlying message in the placeholder:

```
Cannot write decision files - Error: [message]
```

Claude is then to suggest checking three things: that the output directories exist, write permissions, and disk space. It is also to ask the user whether to retry. The technician can read the message, work through those three checks, and have the reviewer accept the retry once the cause is fixed.